Calling an MCP tool straight from a hook became possible in Claude Code 2.1.118. MCP tools are those supplied by MCP servers, and from that release a hook can invoke them directly. The behavior is selected through the hook's `type`, which is given the string value `"mcp_tool"`, written in full as `type: "mcp_tool"`.